"ACV = Replacement Cost − Depreciation" is how a fictional auto claims manual defines Actual Cash Value. Alongside that formula sit invented rules on subtracting the deductible before payment and on the cases where it is waived, a depreciation table for wear parts (batteries, for example, at 20% per year of age up to 80%), and a table of hourly labor rate caps by region. These made-up rules belong to the payout calculation part of the Acme Insurance manual, sample data kept in the claude-cookbooks repository as `cost_optimization/assets/policy_manual.md`.